A systems administrator looks after Claude for two related companies, one on a Team plan and one on an Enterprise plan. After reading that Claude Dashboards had become Claude Data, she needed to know whether staff would see it without any action from her, and where to switch it on or off.

Anthropic's general availability announcement treated the two plans differently. Claude Data was on by default on Team plans, and it was set to turn on by default on Enterprise plans on November 20. Admins can change that setting at any time in Organization settings > Artifacts. For the Team company, the default was already on at the announcement. For the Enterprise company, November 20 was the date to note, and the same settings page gives her control in both.